**What can I actually do with service accounts through the Claude API?**

The Claude API reference lists a Service Accounts group in its beta organization section, and all of its endpoints share the base path `/v1/organizations/service_accounts`. Five operations act on the accounts themselves: create, list, get, update and archive. Three more handle the workspaces tied to a given account, letting you add a workspace, list the account's workspaces and remove one. That makes eight endpoints in total. The workspace operations sit one level deeper, under `/v1/organizations/service_accounts/{service_account_id}/workspaces`. Each of the eight needs an OAuth access token that has the `org:admin` scope, and none of them accepts an Admin API key.